**I copied our Kubernetes `helper.conf` to a VM for SWA-to-Claude federation. Does anything need to change?**

The socket path does. spiffe-helper's `agent_address` points at the Idira Secure Workload Access (SWA) Agent socket, which is `/tmp/swa-agent/public/api.sock` on Kubernetes and `/run/swa-agent/api.sock` on VMs and bare metal. The VM version is:

```text
agent_address = "/run/swa-agent/api.sock"
cert_dir      = "/run/swa-agent/anthropic"
daemon_mode   = true

jwt_svids = [{
    jwt_audience       = "https://api.anthropic.com"
    jwt_svid_file_name = "token"
}]
```

The other settings are identical on both platforms. spiffe-helper writes the JWT-SVID, the SWA token exchanged for Claude API access through Workload Identity Federation, to the `token` file under `cert_dir`. On a VM, use a tmpfs directory for `cert_dir` to keep it off disk. Confirm that your workload can read the file, and that nothing else can.